**Troubleshooting: contextual ingestion shows no new work or no cache savings**

These entries apply to the Python `ContextualVectorDB` class in the Claude Cookbook contextual retrieval guide (September 13, 2024), which has Claude describe each chunk's place in its document before the chunk is embedded.

**Symptom: `load_data` returns at once and a prompt change has no effect.**
The method avoids repeating work. If embeddings and metadata are already in memory, it skips loading. Failing that, it reads `./data/{name}/contextual_vector_db.pkl` when that file exists. Contextualizing, embedding and saving happen only when both checks come up empty. To regenerate contexts, remove the pickle file and create a new instance.

**Symptom: it is unclear whether prompt caching is active.**
Print the usage fields of a Messages API response:

```python
print(f"Input tokens: {response.usage.input_tokens}")
print(f"Output tokens: {response.usage.output_tokens}")
print(f"Cache creation input tokens: {response.usage.cache_creation_input_tokens}")
print(f"Cache read input tokens: {response.usage.cache_read_input_tokens}")
```

`cache_creation_input_tokens` counts tokens written to the cache and `cache_read_input_tokens` counts tokens served from it.

**Symptom: cache reads stay low across a full run.**
Compare the request with the guide's layout. The full document, in `<document>` tags, is the first text block of the user message and has `"cache_control": {"type": "ephemeral"}`. The chunk prompt is the second block and has none.

**What a healthy run looked like.**
For its 737-chunk codebase dataset, the guide reported 70-80% of input tokens read from cache and a cost of about $3 in place of about $15. That result belongs to that dataset in September 2024, and cache read prices differ by model.